A failed login, an odd API call or a changed configuration is only noise when it shows up as a security alert with nothing around it. Clear signals emerge once it is known who the user is, what that person was working on and whether the behavior fits their team's patterns. Anthropic's Jackie Bow describes such internal context as "the missing piece that really helps alerts be contextualized for your environment." At Anthropic, the enrichment step of CLUE Triage, part of the CLUE platform, supplies it.